**Annotated log exercise: from message to edit on a self-hosted Managed Agents server**

An operator is configuring risk detection email on a self-hosted Claude Managed Agents server. Risk detection reviews agent sessions and emails about new high-risk ones. Over several attempts, the operator collected these message fragments from the server log:

```
a key is written twice
mail.username is set and the mail password is not
must be one plain email address
console.url carries a path
```

Work out the edit for each one before reading the notes.

**Line 1** concerns the settings file's structure. Two sections share a name, perhaps because two people each added mail settings. Combine them into a single section.

**Line 2** reports a username with no password. The password belongs in the `CMA_MAIL__PASSWORD` environment variable, so set it there. Removing `mail.username` is the other valid fix.

**Line 3** points at an email address in the settings. The operator had written `Ops Team <ops@example.com>`. Drop the display name and keep the `local@domain` form, `ops@example.com`.

**Line 4** is about `console.url`, the setting that gives emails a link to the console. The value `https://cma.example.com/home` ends in a path. Only the scheme, host, and port are allowed, so use `https://cma.example.com`.

**Finishing.** Restart the server after each fix. On Docker Compose, run `docker compose up` only in a terminal with no `ANTHROPIC_`, `CMA_`, `SSL_CERT_`, or proxy variables set, and use the same `COMPOSE_FILE` value or `-f` options that started the stack.